Yuki coordinates volunteers for a food bank and is always hunting for phone numbers: sometimes a driver she saved herself, sometimes one of her favorites, sometimes a staff member in the organization's directory. She wants to know whether Claude could look these up from RingCentral.

Looking up contacts is one of the things the RingCentral Phone plugin offers, according to its Claude marketplace listing. Five of its tools concern contacts and the directory:

```
platform_list_contacts
platform_list_favorite_contacts
platform_read_contact
platform_list_directory_entries
platform_read_directory_entry
```

Three of the names refer to contacts, one of them to favorite contacts specifically, and two refer to directory entries. Yuki can ask for a person in ordinary language, since RingCentral Phone retrieves information from the user's RingCentral account in response to natural questions.